**Design note: coordinate handling in a chart-parsing service on the Claude API**

*Problem.* The service asks Claude for pixel boxes around chart elements and draws them on uploaded images. Claude reports positions in the image it processes, which is the upload after it has been resized to fit the model's native resolution. If that differs from our copy, the boxes won't match.

*Options.* There are two ways to obtain usable numbers. We can resize before uploading, so our image is the one Claude processes and coordinates correspond one-to-one. Or we can upload the original and rescale whatever Claude returns.

*Decision.* We pre-resize, the more reliable approach, since no conversion is needed afterward. Rescaling remains the fallback for images we cannot alter.

*Detecting when a resize applies.* Side length is not enough. Each image also costs visual tokens, one per 28×28 pixel patch, calculated as `⌈width / 28⌉ × ⌈height / 28⌉`. When that number exceeds the model's visual token budget, Claude resizes the image. The budget is 1,568 tokens for a model on the standard resolution tier and 4,784 on the high-resolution tier, so the service stores the tier of the model it calls and applies the matching limits.

*Validation.* Correct sizing removes conversion errors, but Claude's spatial reasoning still has limits. Every prompt therefore spells out the coordinate format we expect. Before processing at scale, an engineer overlays a sample of returned boxes on their images and checks them by eye.